**Troubleshooting delegation in Claude Managed Agents multiagent sessions**

These entries apply to a coordinator agent configured with `multiagent_20261001` in the Managed Agents beta. A thread is the separate context in which each delegated agent runs.

**A subagent does not know which files to work on.** Threads have the container's filesystem in common, but conversation history is private to each. A path mentioned earlier to the coordinator is invisible to the subagent. Have the coordinator spell out input and output paths in every task. This matters at each step of a specialist pipeline, where a quick extractor (Claude Haiku 5.5 is one option) writes a JSON file per document, a verifier checks those files against the originals, and the lead corrects them and writes the final table to `/mnt/session/outputs/`.

**Delegation should go only to the agents you built.** Disable inline agents in both places, under `subagents` and under `workflows`. With both set, only entries in `predefined_agents` are used.

**A specialist is listed for spawns but not for workflow runs.** Each block has an independent `predefined_agents` list, so an entry in one does not add it to the other. The Python value below, passed to `client.beta.agents.create`, does this on purpose: the reviewer, the test writer and a copy of the lead are subagents, while workflow runs list the reviewer alone.

```python
multiagent={"type": "multiagent_20261001",
            "subagents": {"type": "enabled", "predefined_agents": [reviewer.id, test_writer.id, {"type": "self"}],
                          "inline_agents": {"type": "disabled"}},
            "workflows": {"type": "enabled", "predefined_agents": [reviewer.id],
                          "inline_agents": {"type": "disabled"}}}
```

To use another agent in runs, add its ID to the `workflows` list.